**If I add Conversations & SMS for GoHighLevel and later another MakeBox plugin for GoHighLevel, one plan should cover both, right?**

Yes, that matches what the listing says. The Claude marketplace listing of Conversations & SMS for GoHighLevel states: "One MakeBox plan covers all the tools and all MakeBox plugins for GoHighLevel." The plan therefore spans two things. It includes the full set of MakeBox tools for GoHighLevel, which the listing puts at more than 700 actions, and it includes every MakeBox plugin made for GoHighLevel, of which Conversations & SMS for GoHighLevel is one. A second MakeBox plugin for GoHighLevel falls under the same plan, by the listing's account.